# Questions about Claude Code server-managed settings in Slack, Cowork and CI

Server-managed settings let Owners on Claude for Teams and Claude for Enterprise configure Claude Code from the claude.ai admin console. These answers cover sessions outside a developer's ordinary login.

**Do Claude Tag sessions in Slack channels follow the settings?**
No. They illustrate a general rule: when a session uses an organization service key, which has no member attached, server-managed settings aren't delivered to it.

**Does Cowork on a user's computer fetch them?**
It doesn't. In a local Cowork session, Claude Code doesn't retrieve settings from the claude.ai admin console.

**Are marketplace restrictions lost in Cowork, then?**
The `strictKnownMarketplaces` and `blockedMarketplaces` lists still count, because claude.ai applies them itself. The check happens when a Cowork user adds a marketplace from Cowork's **Customize** or **Plugins** page, or from a git repository on claude.ai.

**Can a managed setting affect the desktop app's browser?**
Two keys do. `browserExternalPageTools` and `disableBrowserExternalNavigation` are read by the Claude desktop app itself, so putting either one in server-managed settings also limits the built-in browser in Cowork and chat.

**How can a CI job that uses a Console API key get the claude.ai policy?**
Create a token with `claude setup-token`, authorize it for the Team or Enterprise organization, and supply it as `CLAUDE_CODE_OAUTH_TOKEN`. Clear out any credential that outranks it in that environment, for instance `ANTHROPIC_API_KEY`. The alternative is endpoint-managed settings: deploy a managed settings file to the machine running the job.

**Does the token work with `--bare`?**
No, because bare mode ignores `CLAUDE_CODE_OAUTH_TOKEN`. Such a job needs the managed settings file.